**Our volume is tiny, but we occasionally see `overloaded_error`. Is something misconfigured on our side?**

Low volume doesn't rule this error out. HTTP 529 `overloaded_error` means the Claude API is temporarily overloaded, which can occur when traffic is high across all users. Your organization's own rate limits surface as a 429 `rate_limit_error` instead.

If you use structured outputs, consider a second cause. A 529 can also indicate that the API is unable to compile your request's JSON output schema at the moment. Retry later when that happens.

By default the SDK retries statuses of 500 and above up to two times, following the `x-should-retry` header when the response has one.